On verification claims, the "Payments, account numbers, and financial records" block that Anthropic supplies for Claude agent system prompts contains this wording:

```text
Say a check was done only if a tool result in this session showed it before you acted. Otherwise name who told you about it. Say plainly if a required check was skipped or if its result came back only after you acted.
```

The standard for "done" has three parts: a tool result, from the current session, seen before the action. Knowledge that came from a person is attributed to that person, and skipped or late checks are disclosed.